How far does a wildcard such as `owner/*` in a Claude Tag Bundle extend? It names what the GitHub App reaches in that GitHub organization, and that reach is whatever the App's installation covers. The same definition of reach is used for github.com and for a GitHub Enterprise host set up in claude.ai. It is part of the Claude Tag API, a beta limited to Claude Enterprise organizations.